A nonprofit director, Amara, is launching a fundraising drive. She needs a plan her staff can write together, a talk for the board, and a landing page in the charity's colors.

Three templates for Claude artifacts (editable, shareable work that opens beside the chat) match these jobs:

- **Docs** makes living documents you write with Claude and your team in real time.
- **Slides** makes presentations from your notes, reports, or work already in the chat. You can edit any slide directly and present without leaving Claude.
- **Design** makes visuals, mockups, prototypes, one-pagers, and landing pages.

Designs and decks can use a design system, so Amara's landing page and board deck pick up her colors, fonts, and components. All three templates are on all plans and on by default, except that Enterprise plans get them by default on October 15, 2026; owners can enable them earlier.